**Asking an MCP server for a skill it does not serve**

When a client requests an Agent Skill's entry with `skills/get` and supplies a URI that matches no skill on that server, the call ends in an error. SEP-2640, the Model Context Protocol's Skills Extension created 2026-04-23 and now Final, has the server report it with the code that `resources/read` already gives for a resource it does not know. That required code is `-32602`, named Invalid params.